**Q: A teammate told me to "run deck-check" on my slides. I've got Claude open in PowerPoint, but I have no idea what she means or where to find it.**

She means `/deck-check`, an example of a Skill (a reusable task recipe) that you can invoke directly in Claude for PowerPoint. Type `/` in the sidebar to bring up the Skills available for PowerPoint, then select `/deck-check`.

The list depends on your setup. With a direct Claude account sign-in, Skills are enabled in your Claude settings. If your add-in connects through a third-party platform such as Amazon Bedrock, Google Cloud Vertex AI, Microsoft Foundry, or an LLM gateway, Skills from your Claude settings aren't available, while built-in skills, admin-provided skills, and skills you upload are.